The operations manager of a translation agency keeps a folder for each client and wants to see which folders her translators hand to Claude in Cowork. Until now she has been asking them in a weekly message.

On a Team or Enterprise plan, Cowork's OpenTelemetry monitoring reports this in the events it exports to her collector. The standard attribute `workspace.host_paths` lists the paths of the folders the user connected to the task. Its value is a string array, so her report should treat it as a list and not as a single path.

Another standard attribute, `terminal.type`, gives the terminal type. For Cowork its value is `non-interactive`. Translators whose sessions run on their own computers need Claude desktop app version 1.1.4173 or later for monitoring to work.